**Mollie MCP server: which tools deal with payments and captures?**

The tool list on Mollie's Claude marketplace page includes five payment tools and two capture tools. For payments there are CreatePayment and CreatePaymentForCustomer on the creation side, GetPayment for retrieval, AggregatePayments, and GetPaymentMethod. Captures get their own pair, CreateCapture and GetCapture. These are among the tools through which the Mollie MCP server, which exposes the Mollie API to AI agents, handles payments.